**A friend at another company calls a Claude model every day. I send the very same ID and get `not_found_error`. Is he making the model up?**

Probably not. The Claude API deliberately hides whether a model exists from callers who cannot use it. A made-up model ID and a real model that your organization has no access to produce the same reply: HTTP 404, error type `not_found_error`, and a message that starts with `model: <id>`, where `<id>` is the ID you sent. His organization may be able to use the model while yours can't, and nothing in the response will confirm that. Compare your ID against his character by character to rule out a typo, then call `GET /v1/models` to see which models your own organization can use.